Returning an empty string and printing an explanation lets a Python script in an Agent Skill on Claude Platform continue when a file read goes wrong. The two handlers below follow a `try` block that opens and reads `path`:

```python
    except FileNotFoundError:
        print(f"File {path} not found, creating default")
        with open(path, "w") as f:
            f.write("")
        return ""
    except PermissionError:
        print(f"Cannot access {path}, using default")
        return ""
```

Only the `FileNotFoundError` handler writes a new, empty file. The `PermissionError` handler supplies the default value without writing. Resolving errors inside the script this way, without deferring to Claude, is explicit error handling.